**Ownership and visibility of moved Claude Security projects**

When projects went from the earlier version of Claude Security to the new experience, access mostly traveled with them. Claude Security is the codebase vulnerability scanner built into Claude, in beta for Enterprise plans. A moved project normally has the same owner and sharing as before: the owner, members and sharing were brought over where possible, along with the findings, their status, and the notes on dismissed or fixed findings.

**The departed-owner exception.** If the owner had already left the organization, the project went to someone it was shared with, or to an organization owner. Either the current owner or someone with "Manage all projects" can change that:

1. Click "Share".
2. Open the role menu next to the new owner's name.
3. Click "Transfer ownership".

**Formerly private projects.** Members who hold "View all projects" can see moved projects that were private before the move. They see the findings too, even when they cannot access the underlying repositories on GitHub. A member's GitHub access is thus not what limits their view of those findings, and the list of people holding "View all projects" deserves a look.

**Gaps in the record.** Someone tracing accountability will not find who dismissed a finding or the date it was first found, because neither was copied. Scan history, the scan schedule and links to fix pull requests were also left out.